Ski season opens in two days, and a resort's lift-maintenance team relies on Claude to read work orders from an internal MCP server. An engineer changed a setting that morning, the new pods never became healthy, and Claude keeps working anyway, so the plan is to look at it after the weekend.

That delay is risky. On a Helm install of an MCP tunnel in Claude Enterprise, a stalled rollout should be corrected immediately. The old pods are the ones still answering, and they serve only until they restart.

The fix depends on the status of one of the new pods, not the old ones. `Pending` raises the question of room in the cluster, `CrashLoopBackOff` leads to the previous container logs, and `CreateContainerConfigError` leads to the Secret named in `tunnel.connectTokenSecret`. For a status with no specific fix, `kubectl -n mcp-tunnel describe pod <pod>` names what to correct.